**Decision Guide: Which Part of the Pixeltable Plugin Fits the Task**

The Pixeltable plugin for multimodal AI applications offers two slash commands and two specialist agents. Each of the four answers a different need.

**No project exists yet.** The `/scaffold` command fits this case. It produces a new Pixeltable project based on a template, and the templates include video search, audio transcription, chat agents, and knowledge bases, among others.

**The pipeline's structure has to be planned.** Schema design for multimodal ML pipelines is the work of the Pipeline Architect agent. It maps out five kinds of components: tables, views, computed columns (columns whose values the system calculates), indexes, and user-defined functions, or UDFs.

**An AI provider needs to be connected.** The `/add-provider` command handles integration. It guides the user through setting up any supported provider, OpenAI or Anthropic for example, so that the provider is wired in as a computed column in the user's tables.

**A pipeline is failing or has gone stale.** Diagnosis belongs to the Debugger agent. It relies on two techniques, CLI inspection and SDK validation, where CLI means command-line interface and SDK means software development kit.

As a short rule, `/scaffold` generates a project, the Pipeline Architect designs a schema, `/add-provider` wires up a provider, and the Debugger diagnoses a pipeline in trouble.